**Dealing with instructions inherited from earlier models on Claude Fable 5.2**

Some instructions written for earlier models raised cost, caused side effects, or had no effect on Claude Fable 5.2 in Anthropic's testing. They can hide in six places: system prompts, skills, agent files, memory files, notes, and the text of the harness that runs the agent. Each such practice should be either deleted or tested. Reading through this carried-over material is step two of a Claude Fable 5.2 migration, right after the `effort` level is set and evaluated.